A real-estate analytics company has an interactive agent on `claude-opus-5-6` whose slow valuation tool replies "working on it" and delivers numbers minutes later. The team wants to reuse the same conversation builder for an overnight run over many listings through batch processing on the Claude API.

The interactive agent relies on async tools, where a `tool_result` block with `status: "running"` keeps a call open for later results. In batch processing, a `tool_result` block can't have a `status` field at all. That rules out `running`, and `completed` and `failed` too.

For the overnight run, the application lets each valuation finish and includes an ordinary final result:

```json
{
  "type": "tool_result",
  "tool_use_id": "toolu_01",
  "content": "Estimated value for listing 5521: $410,000."
}
```

A block with neither `status` nor `is_error` means that the call has ended. For an error, `is_error: true` carries the same meaning as `failed`.